**Handover memo: you now own the signing key**

Welcome to the rotation. Our self-hosted Claude Managed Agents servers use agent identity: they sign short-lived tokens that name each agent, and the MCP servers and gateways on the other end (receivers) check those tokens against public keys that we publish. Here is what to know about the private key.

*How it was made.* At the top of the extracted archive, we ran:

```bash
mkdir -m 700 agent-identity
openssl genpkey -algorithm RSA -pkeyopt rsa_keygen_bits:2048 -out agent-identity/signing-key.pem
```

We then exported and published the public keys. Please don't replay those two setup steps. Doing so can overwrite our key and publish another one, and receivers would refuse our servers' tokens.

*How to replace it on a schedule.* Publication comes before use. Publish the new key, wait until every receiver has it, and only then let the servers sign with it. The old key remains published until the tokens it signed have expired, which is what the `published_key_files` setting is for.

*What to check before a rollback.* Rolling back an upgrade starts the old release from its old values files or Compose directory. After a key change or a leak, those may hold or name an earlier key. If so, swap in the key currently in use and its files first, and make `published_key_files` match the current settings. An old list can return a leaked key to our key set.

*An open option.* The key is a file today. The server can keep it out of files through `kms_key`, which works with AWS KMS or Google Cloud KMS, or through `key_secret`, which uses our secret manager.